**`system.message` during a `requires_action` pause**

`system.message`, the Claude Managed Agents (beta) event for adding system-level context, has an ordering rule while a session is idle with a `requires_action` stop reason. In that state the event must trail a tool result event within the same request. Sending it alone, or together with a `user.message`, gets it rejected by the API until you resolve the pending tool events. Sessions with async tools are a special case and can accept a `user.message` followed by a `system.message`.